Getting deep research that comes with citations takes one step that ordinary searching does not, namely signing in. Looking something up on the web or reading a page needs no account. This is how access works in Parallel, the Claude marketplace plugin for web search, web research and web scraping of public pages.